**Implementing tool use in workflows with Claude**

Implementing tool use successfully in workflows with Claude is the goal of one of Anthropic's educational courses, which Anthropic says teaches everything needed to do so. The suggested sequence in the anthropics/courses GitHub repository puts four courses ahead of it, starting with Anthropic API fundamentals. This fifth course is titled simply Tool use.